Ifeoma Musa is designing a database table to cache what her publishing tool learns about each Claude model, and she needs to know which columns to create before she writes the sync job.

Her job will call the Claude API's beta Get a Model endpoint, `GET /v1/models/{model_id}`, which returns a `BetaModelInfo` object. The example response for that endpoint has these top-level fields: `id`, `allowed_fallback_models`, `capabilities`, `created_at`, `deprecated_at`, `display_name`, `lifecycle`, `line`, `max_input_tokens`, `max_tokens`, `retires_at` and `type`. In the example, `type` has the value `"model"`, `allowed_fallback_models` is an array, and `capabilities` is a nested object.

Ifeoma maps the simple values to ordinary columns, stores the three timestamps (`created_at`, `deprecated_at`, `retires_at`) as dates, and keeps `capabilities` as a JSON column because of its nesting.